An installer of rooftop solar panels has an agent that pulls output readings from an inverter vendor and also reaches several other sites. The developer wants the vendor's key to travel to the vendor and nowhere else.

Claude Managed Agents (beta) handles this through two settings on each environment variable credential in a vault. First, `injection_location` should name request headers only. Second, the credential's own `networking` (`Networking` in C# and Go) should be `limited` and list the exact hosts the key is for. Wildcards, shared-hosting domains, and hosts that echo request headers stay off that list, because responses reach the sandbox unredacted. Leaving the credential `unrestricted` has a wide effect: Managed Agents then replaces the sandbox's placeholder with the real secret in requests to any host the environment lets the sandbox reach. These credentials work in cloud environments and are unavailable in self-hosted sandboxes.